**Q: When my MCP server asks the host for an LLM call and hints at a preferred model, the hint has to be the complete, exact model name, doesn't it?**

No, a partial name is enough. In MCP sampling, the feature through which a server delegates an LLM call to the host, model preference hints are substring-matched. The server-capabilities reference of the `build-mcp-server` skill, in Anthropic's `mcp-server-dev` plugin, gives this example: the hint `"claude-3-5"` matches any Claude 3.5 variant.

Sampling itself requires client support, so the server should check `clientCapabilities.sampling` before it sends a request at all. If the client lacks that support, the fallback is to bring your own LLM.